Half an hour into building his agent, Viktor, a backend developer, is still swapping parts in and out. The answers barely move, and the one-paragraph instruction that he started with remains unchanged.

He is spending his effort in the wrong place. In the breakouts of Anthropic's Agent SDK workshop (`anthropics/agent-sdk-workshop`), participants combine pre-built tool categories and sub-agents and write a system prompt for the result. According to the workshop, component selection usually stabilizes in the first 10 minutes, and prompt tuning is where the real work is. Viktor should settle on a set of components and turn to the system prompt, which sits in the same `config.py` file as his picks. He tweaks one thing in the prompt, runs `./workshop breakout <name>`, judges whether the output got better or worse, and repeats.